**Redline granularity in the vendor-agreement-review skill**

The `vendor-agreement-review` skill, part of the commercial-legal plugin in Anthropic's claude-for-legal GitHub repository, instructs Claude to "edit at the smallest possible granularity" when it redlines, meaning when it marks proposed changes on a vendor's draft contract. The skill treats a redline as "a negotiation artifact, not a rewrite." In its reasoning, replacing a clause wholesale tells the other side "we threw out your drafting." That move is aggressive, makes the counterparty re-read the entire clause, and throws away the parts of their drafting that were fine.